# Troubleshooting: `claude plugin eval` can't find the plugin or its cases

`claude plugin eval` is the Claude Code shell command (v2.1.269 or later) that runs a plugin against test cases and scores the results. The three symptoms below mean that it couldn't locate something it needs.

**"cannot be evaluated where sessions load it"**

This refusal appears when the target is the name of a plugin installed from a marketplace that you added from a local path, and no session could load the plugin from that marketplace now. The command exits with code 1. Read the sentence that follows `no session could load it now.`, because it names what failed, such as a marketplace folder whose catalog is unreadable or no longer lists the plugin. Inspect the marketplace and repair what the message names, for example by restoring the directory or re-adding the catalog entry. You can also skip the marketplace and evaluate the source directory:

```bash
claude plugin marketplace list
claude plugin eval ./plugins/formatter
```

**"No eval cases found"**

Either the eval directory in effect holds no `<case>/prompt.md` or `<case>/case.yaml`, or the `--case` and `--tag` filters excluded every case. Run from the plugin root, or create a suite with `claude plugin eval init`.

**No `W/OUT` column, or "ablation requested but no plugin resolved"**

The `W/OUT` column reports the runs made without the plugin. When it is missing, or a case fails with that message, the usual cause is that no plugin was found for the case. Add the path from the case directory to the plugin directory:

```yaml
plugins: ["../.."]
```

One situation needs no fix: if every case resumes a transcript through `context.history_file`, those cases run one arm by default and the column is expected to be absent.